`global` is the location value in the URL for retrieving Managed Agents sessions through `claude.googleapis.com`. It appears as `locations/global`, between the project segment and the workspace segment, and it is written literally while the project and workspace come from environment variables.

```
https://claude.googleapis.com/v1/projects/$ANTHROPIC_GOOGLE_CLOUD_PROJECT/locations/global/workspaces/$ANTHROPIC_GOOGLE_CLOUD_WORKSPACE_ID/invoke/v1/sessions
```

This is the address of List Sessions (`GET /v1/sessions`, in beta on the Claude API) on Google Cloud (Anthropic managed).